**Appending a rule straight after Claude finishes answering**

*Claude replies, my code notices it rambled, and I immediately push a system message saying "be brief." Then the Messages API rejects my request. Why?*

An ordinary `assistant` reply is not a valid predecessor. A mid-conversation `system` message that carries content (`text`, `tool_addition` or `tool_removal` blocks) may directly follow only two kinds of turn: a `user` turn, including one made of `tool_result` blocks, or an `assistant` turn that ends in a server tool result. Anything else before it returns a 400 error.

Hold the instruction until the user's next message arrives, then append it after that message:

```json
[
  {"role": "user", "content": "What is a mutex?"},
  {"role": "assistant", "content": "A mutex is a lock that..."},
  {"role": "user", "content": "And a semaphore?"},
  {"role": "system", "content": "Be brief."}
]
```